Entries in `authorization_servers`, the field of a Model Context Protocol (MCP) server's Protected Resource Metadata document that lists its authorization servers, are each an independent OAuth 2.0 authorization server. Consistent with RFC 6749 Section 2.2, a client identifier is unique to the authorization server that issued it. The 2026-07-28 MCP specification therefore says clients MUST maintain separate registration state, meaning client credentials and tokens, for each authorization server. Clients also MUST NOT assume that credentials valid for one will be accepted by another.